An in-house lawyer at a furniture maker wonders how an assistant could draft questions for a witness without first being told what the case is about or where the documents are kept. In Anthropic's claude-for-legal repository, the litigation-legal plugin's deposition-prep skill has Claude begin by loading the plugin's configuration file:

```
~/.claude/plugins/config/claude-for-legal/litigation-legal/CLAUDE.md
```

Two things come from that file. One is the case theory, made up of the theory itself, the pivot fact (the fact the case turns on), and the key facts for and against. The other is the eDiscovery platform in use. The skill builds a deposition outline from the documents and the case theory, so the theory organizes the topics and the platform is where Claude pulls the witness's documents.